Teams at Anthropic were permitted to approve their own project when Claude judged the launch to carry low enough risk. The security team made this change after becoming confident that Claude's risk assessments were accurate. Jason Clinton, Anthropic's Deputy CISO, described the arrangement on July 21, 2026 as part of the company's automated project security review (PSR) process in "How Anthropic secures its AI-native software development lifecycle."